Linked billing (beta), which has Anthropic bill a platform's customers directly, is set up from the Claude Console. The platform creates an OAuth app, selects "Bill and link to organizations" under **What the app can do**, and accepts the Linked Billing Terms when prompted. On the app's **Client authentication** tab it configures client authentication, an operator service account, and a default workspace. Next it adds a button that starts linking, such as "Link your Claude organization," using Anthropic's branding samples. It creates one user profile for each customer organization that will pay and publishes the app when ready for customers.